**I've set `budget_tokens` for thinking on older Claude models. How do I size the thinking budget on Claude Fable 5.2?**

Claude Fable 5.2 doesn't work through a manual budget. The `budget_tokens` approach is called extended thinking, and it is a mode of earlier models. Claude Fable 5.2 uses adaptive thinking as its only thinking mode, and the model itself judges how much thinking a request needs.

Adaptive thinking on Claude Fable 5.2 is always on, with no way to switch it off. Your control is the effort parameter, which steers how deeply the model thinks and defaults to `high` for this model on the Claude API. When moving from an earlier model, pick an effort level for each workload in place of a token count.